**Q: My container log in the `docker-memory/` self-hosted sandbox demo (anthropics/claude-quickstarts) shows `failed to download skill`. My guess is that's normal, since this variant keeps the environment key out of the container. Am I right?**

A: Yes, that line is expected. The skills API takes the environment key, which is the credential the host uses to poll the self-hosted environment for work. The `docker-memory/` variant never puts that key in a container. Each container runs the Python SDK's `EnvironmentWorker` with only a per-session token, so that one session cannot reach another session's work or memories. With no environment key inside the container, the skill download fails and logs that message. The demo's README covers this behavior.